**A summarization job that never asked for thinking**

Take a job that summarized documents on Claude Sonnet 4.6 with no thinking setting in its requests, so all of its output allowance went to the summary. Pointed at Claude Sonnet 5, the same requests think adaptively, and that thinking draws on the same hard cap as the summary text. Trying thinking on at a lower effort level is recommended for a case like this. The cap to revisit is the `max_tokens` parameter.